After each run, an agent for a real-estate listings site leaves behind several generated brochures. The developer has been asking it to recite the filenames in its final message and parsing that text to learn what was produced. The Files API offers a direct lookup for Managed Agents: its List operation, filtered by `scope_id`, returns the files a session wrote to `/mnt/session/outputs/`.

The HTTP request is `GET /v1/files?scope_id=...`. In the TypeScript SDK, the call passes the `managed-agents-2026-04-01` beta alongside the filter:

```ts
const outputs = await client.beta.files.list({
  scope_id,
  betas: ["managed-agents-2026-04-01"],
});
```

The `scope_id` value identifies the session whose outputs the site wants. For the brochures to show up, the agent should save them in `/mnt/session/outputs/`, since that directory is what the filter covers. Each brochure can then be fetched by ID with `client.beta.files.download(id)`.